**SNOMED CT Terminology: supported editions**

The SNOMED CT Terminology connector for Claude works across all editions of the SNOMED CT clinical terminology that are available on the connected backend. The International, US and Australian editions are named as included. Coverage carries a condition: it is defined by what the connected backend holds, so the set of usable editions follows that backend.